When a newly written skill is missing from the list that `/skills` prints in Claude Code, check whether it was saved as a lone file such as `.claude/skills/name.md`. That layout keeps the skill out of the list. Each skill needs a folder of its own, so create `.claude/skills/name/` and put the skill's content inside it in a file called `SKILL.md`.